To pass validation before upload to Tres Finance, a TRON address must match `^T[1-9A-HJ-NP-Za-km-z]{33}$` and a TEZOS address must match `^tz[123][1-9A-HJ-NP-Za-km-z]{33}$`. Solana wallets need 32–44 Base58 characters, checked with `^[1-9A-HJ-NP-Za-km-z]{32,44}$`. Bitcoin wallets may use any of three forms, P2PKH beginning `1`, P2SH beginning `3` or Bech32 beginning `bc1`, within a length of 25–62 characters. Claude applies these on-chain checks under the `tres-wallets-upload` skill of the TRES Finance plugin for Claude Code.